**`You are not signed in to your organization's gateway`**

A developer on Claude Code 2.1.336 or later may see each prompt refused with a message that starts `You are not signed in to your organization's gateway`. This happens when the organization's Enterprise Admin Console connection is an Amazon Bedrock proxy reached through the identity provider, the sign-in flow isn't `broker`, and the developer is signed in to the organization but can't sign in to the proxy. The missing piece is the terminal's redirect URI at the identity provider. The admin registers it, and the developer then runs `/login`.